**Support reply: will our model and cloud work with MCP servers in Managed Agents?**

Hello,

You asked whether an agent in Claude Managed Agents can call a service that you run yourself. If the service is exposed as a Model Context Protocol (MCP) server, the MCP connector is the feature to use. It gives agents access to external tools, data sources and services through that standard protocol. It is in beta, under the header `managed-agents-2026-04-01`.

On models, these are supported:

- Haiku: claude-haiku-5-5, claude-haiku-4-5-20251001
- Sonnet: claude-sonnet-5-6, claude-sonnet-5-5, claude-sonnet-5, claude-sonnet-4-6
- Opus: claude-opus-5-6, claude-opus-5-5, claude-opus-5, claude-opus-4-8, claude-opus-4-7, claude-opus-4-6, claude-opus-4-5-20251101
- Fable: claude-fable-5-2, claude-fable-5-1, claude-fable-5
- Mythos: claude-mythos-5-2, claude-mythos-5-1, claude-mythos-5, claude-mythos-preview

On platforms, the beta is available on four: the Claude API, Amazon Bedrock, Claude Platform on AWS, and Claude Models on Google Cloud (Anthropic managed). Amazon Bedrock needs separate attention. AgentCore Gateways replace server URLs there, and the default permission policy differs, so read the guide to Claude Managed Agents for Amazon Bedrock before you configure anything on it.

Two defaults tend to surprise people in their first test. An `mcp_toolset`, the `tools` entry that exposes a server's tools to the agent, starts with all of those tools enabled. Its permission policy starts as `always_ask`, meaning a user approves each tool call before it runs. You can change that behavior with `permission_policy`. The `always_ask` default is the one that does not carry over to Amazon Bedrock.

On data handling, the feature is not eligible for zero data retention (ZDR), apart from self-hosted Managed Agents under Legacy ZDR. Sessions are stateful resources, and their transcripts remain until you delete them.

Regards,
Developer support